After **Link and authorize**, the Linked billing approval page has nothing more to show. The button sits on the final review screen, where a customer's Admin or Billing member checks what the app can do, including the spend cap. Once it's clicked, the browser goes back to the developer's app, and no confirmation screen appears in between. Linked billing, which bills an app's usage to the customer's Claude organization, is in beta on the Claude API.